Two teams at a publishing house contribute to the company's catalog of Claude add-ons. One hands over a packaged archive, and the other points to a repository. Lucía, the build engineer, checks both by eye and wants her Rust pipeline to run a proper check on either form.

The Anthropic Rust SDK has two plugin marketplace validation methods on `client.organization().plugin_marketplaces()`, one for each form. `validate_archive(PluginMarketplaceValidateArchiveParams)` calls `POST /v1/organizations/plugin_marketplaces/validate_archive`. `validate_repository(PluginMarketplaceValidateRepositoryParams)` calls `POST /v1/organizations/plugin_marketplaces/validate_repository`.

```rust
// archive_params: PluginMarketplaceValidateArchiveParams
client.organization().plugin_marketplaces().validate_archive(archive_params).await

// repo_params: PluginMarketplaceValidateRepositoryParams
client.organization().plugin_marketplaces().validate_repository(repo_params).await
```

Both methods return `PluginMarketplaceValidationReport`, so Lucía writes one function that processes the report whichever team submitted the work. Neither path contains a marketplace ID.